**Span content** appears in the **Traces** section of a Claude OpenTelemetry destination and offers two choices, **Metadata only** and **Full content**. Choosing **Full content** makes an optional **Maximum content size in MB** available under **Advanced**; it caps how much content the Claude API sends in each span. The Console prefills it according to the selected **Provider**. You can adjust it to what your observability platform accepts, or clear it so that the API sends as much as it allows.